**`WORKDIR /tmp` for a Claude Code install in Docker**

`WORKDIR /tmp` sets the working directory in a Dockerfile, and adding it is one fix for a Claude Code install that hangs in Docker. The line has to come before the `RUN` instruction that launches the installer, so that the working directory is already set when the install script starts:

```dockerfile
WORKDIR /tmp
RUN curl -fsSL https://claude.ai/install.sh | bash
```